# How to sign in to an Amazon Bedrock proxy with your identity provider in Claude Code

These steps apply to organizations managed in Anthropic's Enterprise Admin Console and rely on features that Claude Code 2.1.336 added on December 3, 2026.

1. **Confirm the version.**

   ```
   claude --version
   ```

   Identity provider sign-in for a Bedrock proxy arrived in 2.1.336.

2. **Have an admin register the callback.** The address is `/gateway-sign-in/callback`. Registration comes first; the user's sign-in depends on it.

3. **Check the connection's base URL.** The same release let console organizations put a base URL on Amazon Bedrock connections, and also on Mantle, Google Cloud's Agent Platform and Microsoft Foundry connections. If the Bedrock connection is in AWS GovCloud and has no base URL, 2.1.336 made it use the FIPS endpoints.

4. **Sign in from Claude Code.**

   ```
   /login
   ```

5. **Review the result.**

   ```
   /status
   ```

   For console organizations, 2.1.336 added rows here that show the AWS profile the organization chose and how its sign-in relates to any `ANTHROPIC_BASE_URL` you set yourself.

**A caution for scripts that read the base URL.** When a console organization sets `ANTHROPIC_BASE_URL`, three kinds of process stopped receiving it in 2.1.336: managed hooks, managed MCP servers and credential helpers. A credential helper that used to read the organization's value from that variable will not find it there, so check any such helper or hook after upgrading.